Observe mode in the pull request review crew (anthropics/claude-quickstarts) keeps the crew's check green whatever it finds. A run that stopped early or reached its cap still passes, with a warning on the run. No fixes are offered: no suggested change, no branch and no stacked pull request. The comment still lists each finding, and the fixes and their tests are in the run's artifact. To offer fixes while observing, set:

```toml
[review]
offer_fixes = true
```